`CreateMessageResult`, `ModelHint` and `ModelPreferences` are Model Context Protocol (MCP) types used in sampling, the feature through which a server asks the client to sample an LLM. All three are deprecated as of protocol version 2026-07-28 under SEP-2577. Deprecation does not remove them at once: they remain in the specification for at least twelve months, and the deprecated features registry tracks them.